**Q: Is zoom/videosdk-nextjs-quickstart the right starter repo even if my project still uses the Pages Router?**

Yes, though you want a particular branch. zoom/videosdk-nextjs-quickstart is the official quickstart repository for using the Zoom Video SDK with Next.js. The framework reference in the Zoom plugin (a partner-built Claude plugin in Anthropic's knowledge-work-plugins repository) points to that repository for App Router projects, and to its `pages-router` branch for Pages Router projects.

App Router: https://github.com/zoom/videosdk-nextjs-quickstart

Pages Router: https://github.com/zoom/videosdk-nextjs-quickstart/tree/pages-router

Both routing styles are served by the same repository, so a Pages Router project should work from the `pages-router` branch.